# Glossary: Keeping Tools and Tool Data Out of Claude's Context

These Claude API terms describe ways to limit what occupies the context window or to protect the prompt cache.

**Mid-conversation tool changes (beta).** A feature that lets an application add or remove tools between turns while the cached prompt prefix survives. Ordinarily the `tools` list is fixed for the life of a conversation, because editing it changes the very front of the prefix and invalidates the entire cache. The feature needs a beta header and a supported model; Claude Sonnet 5 is not supported.

**Deferred tool.** A tool declared in `tools[]` with `"defer_loading": True` (Python spelling). The request knows about it, but it is not loaded into the model's context until something surfaces it, such as a `tool_addition` block.

**`tool_reference`.** The shape `{"type": "tool_reference", "name": "get_forecast"}`, which points to a tool by name. A `tool_addition` that uses a reference works only when that tool is already declared in `tools[]`.

**Tool search.** A server-side tool through which Claude discovers tools dynamically from a large library, so not every definition must be loaded. It suits applications that have many tools, of which any one request needs only a few. The schemas that Claude discovers are appended to the request, not swapped in for existing ones, which preserves the prompt cache.

**Programmatic tool calling.** A server-side capability in which Claude composes tool calls into a script. The script handles each result with normal control flow, and only its final output returns to Claude's context.

**Code execution container.** The place where that script runs. When the script invokes a tool, the container pauses, the call executes, and the result goes back to the running code.